**What happens if a bot or a broken form floods my inbox overnight?**

Claude stops and asks. The speed-to-lead skill in Anthropic's Small Business plugin says "Volume anomalies always stop and ask, in every mode," since a broken web form or a bot can generate dozens of submissions. Its gotchas file warns that a burst of replies, 32 from the owner's domain in one hour in its example, destroys the owner's sending reputation and hurts their real customer mail for months afterward. The message it wants the owner to get looks like this:

```
32 inquiries overnight, 6x normal, 19 near-identical. Looks like a form loop
or a bot. I haven't replied to any — want me to send the 3 that look real?
```